`always_allow` is the permission policy that a Claude Managed Agents (beta) session reverts to when a mid-session tool update drops its settings. The `tools` array given to `sessions.update()` replaces the old array in full. An array that fails to keep the toolset's `default_config` and `configs`, and each custom tool's `permission_policy`, resets the policy and also turns the web tools back on. This is a security pitfall, because an edit meant to add one tool can loosen restrictions that were set earlier.